**`tool_name_conflict` (Claude Messages API)**

`tool_name_conflict` is an HTTP 400 error code in the Claude Messages API. It is raised when a tool made available in `messages` takes a name that is already held by an available tool of another kind, or by an available tool of another MCP (Model Context Protocol) server. The `details` object, `ToolNameConflictErrorDetails`, carries the code in its `error_code` field:

```json
{"error_code": "tool_name_conflict"}
```